**Q: Which columns do consents and contracts get in the integration-management CSV export?**

In the CSV export of the integration-management skill, part of Anthropic's corporate-legal plugin for post-closing M&A work, each has its own list.

Consents:

```
id, counterparty, contract_type, required_consent, pa_deadline, status, assigned_to, obtained_date, notes
```

Contracts:

```
id, name, counterparty, contract_type, annual_value, assignment_mechanism, tier, required_consent, pa_deadline, status, assigned_to, notes
```

Eight columns appear in both lists, including `pa_deadline`, where PA stands for purchase agreement. The consents list has `obtained_date`, which the contracts list lacks. Contracts rows add four columns that consents rows do not have: `name`, `annual_value`, `assignment_mechanism` and `tier`.